Reviewing automated bug fixes, a QA lead worries about patches that edit unrelated files or come with a test that would have passed anyway. He wants weak work sent back for another try. The Sentry autofix quickstart in anthropics/claude-quickstarts, which opens a Claude Managed Agents session for each Sentry issue, suggests its Outcomes extension for this. The host kicks off the session with `user.define_outcome` and a rubric instead of `user.message`, so a grader sends weak fixes back for another iteration. The quickstart's CLAUDE.md proposes three rubric items: the new test fails before the fix, the whole suite passes after it, and the diff touches only what the root cause needs. Like the other extensions, Outcomes is offered only once the basic fix loop works.